Activity events are one of the two kinds of data to which the Claude Compliance API gives programmatic access. Anthropic lists logins, admin actions and configuration changes as the events covered. They span both Claude Enterprise and the Claude Platform, which sets them apart from the API's other data type, conversation content, described by Anthropic as coming from Claude Enterprise.